Before a release, a QA tester at a language school opens the staff app on her Android phone, joins a class as a participant, and sees it work. The developers have just raised the version of the embedded meeting library, and she asks whether that single check is enough.

According to the Zoom plugin for Claude, more testing is needed. After a Zoom Meeting SDK version bump in a React Native app, its version drift guidance says to re-test both the join flow and the host-start flow, and to validate platform-specific flags for Android and iOS separately. The reason it gives is that the wrapper and the native SDKs evolve.

Her test plan therefore covers joining a meeting and starting one as host, and it treats the Android flags and the iOS flags as two separate checks.